**Q: For style, I swapped one Latin letter in my plugin's display name for a Cyrillic one that looks the same. Harmless for a Claude plugin directory listing?**

That swap blocks submission. The directory requires `displayName` and `author.name` in `plugin.json`, the plugin's manifest, to be written in one writing system, without look-alike letters or invisible characters. A Cyrillic letter inside a Latin name mixes two writing systems and is a look-alike as well.

This finding has no title in the developer portal's validation report, so the report states the rule in words and marks it **Blocking**. Rewrite the value in a single writing system, check both fields for invisible characters, push the fix, and select **Re-validate** on the **Source** step of the submission form.